Before deciding to reference uploaded PDFs instead of encoding them, a team running Claude on Microsoft Foundry should look at its deployment type. Reading PDFs is available there with all Claude models through the Messages API. Naming a document by its `file_id`, the identifier returned by a Files API upload, works under one kind of deployment only, the one called Hosted on Anthropic.